# How to Send a Preserved-Thinking Measurement Request on the Claude Messages API

Preserved thinking ties each `thinking` block to the conversation that produced it, on models such as Claude Fable 5.2 and Claude Fable 5.1. These steps replay captured traffic over HTTP to learn which blocks no longer match their history.

1. **Choose a test slice.** Use captured requests whose `messages` hold the full history, with thinking blocks replayed verbatim.

2. **Add the beta header and the field to every request.** Together they switch on enforcement per request and put the report in the response.

```http
POST /v1/messages
anthropic-beta: thinking-binding-controls-2026-08-01

{"model": "<the target model>", "max_tokens": 4096,
 "thinking": {"type": "adaptive", "block_binding": {"prefix_mismatch_behavior": "drop_block"}},
 "system": ..., "tools": [...],
 "messages": [ ...the full history with thinking blocks replayed verbatim... ]}
```

3. **Spell the field exactly.** It is `prefix_mismatch_behavior`, inside `thinking.block_binding`. Two values exist: `"error"`, which fails the request, and `"drop_block"`, which removes the mismatched blocks. Measurement uses `"drop_block"`, set explicitly.

4. **Give captures without a `thinking` key an adaptive configuration.** `block_binding` lives inside `thinking`, so the object has to be present. On Claude Fable 5.2, a request that omits the key is already running with `{"type": "adaptive"}`, so writing it out matches the mode production used.

5. **Leave the compared prefix alone.** Send `system`, `tools` and `messages` exactly as production sent them. The verdict is unaffected by fields outside that prefix: `max_tokens`, `stream`, `tool_choice`, the thinking configuration, `temperature`, `top_p` and `top_k`.

6. **Read `input_transformations`.** This top-level response array lists each removed block as a `thinking_dropped` entry and is `[]` when nothing was dropped and nothing failed.